Which workspaces belong to this promoter? The operations engineer at an event-ticketing platform has been guessing from workspace names, and he needs a definite answer before removing the promoter's customer record from Claude Platform.

The record is a user profile with a `uprof_` ID, and it can't be deleted until every workspace attached to it is archived. The dependable way to find those workspaces is the Admin API, which needs admin access:

1. List the workspaces.
2. Read every page of the list.
3. Keep each workspace whose `user_profile_id` matches the promoter's profile ID.

On Claude Platform on AWS, one listing isn't enough for a company spread across several accounts or regions. The engineer lists workspaces in each AWS account and each region in use. Archiving the matches can't be undone and halts all requests through them.